`tools` accepts both kinds of tool definition in a single Claude API request. This Python list pairs the web fetch server tool, which Anthropic runs, with `run_command`, a user-defined client tool that your code runs:

```python
tools = [
    {"type": "web_fetch_20250910", "name": "web_fetch", "max_uses": 5},
    {
        "name": "run_command",
        "description": "Run a shell command on this computer and return its output.",
        "input_schema": {
            "type": "object",
            "properties": {
                "command": {"type": "string", "description": "The command to run"}
            },
            "required": ["command"],
        },
    },
]
```

The schema for `run_command` is an object with one required string property, `command`.